# Code review: "Add design system sync"

This pull request follows a first run of `/design-sync`, the Claude Code command that publishes a React design system's components to claude.ai as a Design System artifact. It adds one line to `.gitignore`:

```text
.design-sync/
```

**Comment 1: remove this ignore rule.** Claude records the artifact's link in `.design-sync/artifact.json`. That file needs to be committed so that everyone's later syncs update the same artifact. We are on a Team plan, so please also make the other maintainers editors of the artifact, which is what lets their syncs publish to it. Enterprise has the same rule.

**Comment 2: the exclusions are hidden too.** You mentioned telling Claude to exclude some components so the sync would fit. That change lands in `.design-sync/config.json` and should be committed. The ceiling is 4,080 published files and 256 MiB in total, counting up to two files per component. A first sync after a move from standalone Claude Design also counts the moved files.

**Comment 3: check your version.** Your description says the sync stopped near 1,000 files. That can happen before Claude Code v2.1.334, so update and see whether the exclusions are still needed. The update matters for another reason: our machines set `DISABLE_TELEMETRY`. That variable, `DO_NOT_TRACK`, and `CLAUDE_CODE_DISABLE_FEATURE_FLAGS` can stay set on v2.1.334 or later, as long as `ANTHROPIC_BASE_URL` is unset or points at `api.anthropic.com`. The earlier minimum of v2.1.329 applies only with feature-flag fetching on.

**Comment 4: fix the contributor note.** It tells people to adjust components on the artifact's page. The page is read-only after a sync. Contributors should edit the code and rerun `/design-sync`.